**Questions and Answers: Social Content, Communities, and the AirOps AI Marketing Platform**

**What is the AirOps AI Marketing Platform meant to achieve?**
Its Claude Marketplace listing says the aim is to turn AI discovery into revenue. The listing names three means for doing so: AEO strategy, multichannel execution, and agents for marketers.

**How does the platform deal with creators and social media?**
AirOps calls this activity amplifying influential voices and channels. The company says users can track where creator and social content is most impactful for AI discovery. They can also discover new areas for investment and manage partnerships.

**Which online communities does AirOps name?**
Under the activity it calls engaging key communities, AirOps names forums, Reddit, and review sites. It says the platform helps users participate in them.

**Why participate in those communities?**
AirOps gives two purposes: influencing buyer journeys and influencing AI citations.

**Does AI discovery come up in the creator and social work specifically?**
Yes. AI discovery is the term in the platform's tagline, and it is also what AirOps says the tracking is about: users track where creator and social content is most impactful for AI discovery.

**Where can the platform be bought?**
The AirOps AI Marketing Platform can be purchased through the Claude Marketplace.

**Can an Anthropic commitment be used for it?**
An organization with an existing Anthropic commitment can apply that commitment to the AirOps AI Marketing Platform.